**`retrieve_metadata` and the `/content` path**

`retrieve_metadata` is the SDK method for GetFile in the Claude Files API, which is out of beta. It corresponds to `GET /v1/files/{file_id}` and returns the file's metadata. Downloading the file's content is a separate operation, DownloadFile, reached by appending `/content` to the same path:

```http
GET /v1/files/{file_id}           GetFile (metadata)
GET /v1/files/{file_id}/content   DownloadFile (content)
```